Ticket kiosks in a chain of ferry terminals use the Claude API to answer travelers' questions, and their software is updated rarely. The lead engineer worries that a field his code sends or reads could vanish between updates, and he is considering a proxy server just to absorb such changes.

Claude API versioning already addresses this worry. Every request names a version in the `anthropic-version` header, and for any given version Anthropic preserves the existing input parameters and the existing output parameters. While the kiosks keep sending the same version, the parameters they send and the fields they read remain part of that version.

The commitment is tied to documented use: generally, Anthropic will not break usage that follows the API as its reference describes it. A version can still gain things, such as optional inputs or extra output values, so the kiosk code should tolerate additions.